A market research tool exits its read loop the moment any error shows up in the event feed. Its developer suspects that the client is walking away from work still in progress.

That can happen in a Claude Managed Agents session with async tools. There the agent writes scripts that call its tools, Anthropic's servers run them, and those scripts can stay open after a `session.error` event. A client that leaves could miss calls that need its answer. The fix is to log `event.error.message` and continue. In Python, inside the loop over `client.beta.sessions.events.stream(session.id)`:

```python
if event.type == "session.error":
    print(f"Session error: {event.error.message}")  # keep reading
```

The loop ends on other events: a `session.status_idle` whose `stop_reason.type` is not `"requires_action"`, or a `session.status_terminated`. Until one of them arrives, the research tool goes on answering tool calls and showing agent messages.